**Glossary: five Java types behind a streamed Claude Messages API call**

The Anthropic Java SDK can deliver a reply from the Claude Messages API as a stream, meaning a sequence of events that arrive while the reply is being generated. Five types appear in that code.

**`StreamResponse`** (package `com.anthropic.core.http`). The object that `client.messages().createStreaming(params)` returns. It is opened in a try-with-resources block, and its `stream()` method supplies the events.

**`RawMessageStreamEvent`** (package `com.anthropic.models.messages`). One event of the stream, and the type parameter in `StreamResponse<RawMessageStreamEvent>`.

**`MessageAccumulator`** (package `com.anthropic.helpers`). A helper that rebuilds the finished message from the events, so the application has no need to glue deltas (the incremental pieces of content) together. The static factory `MessageAccumulator.create()` supplies an instance, which is made before the stream opens, and `accumulate` receives each event.

**`BetaMessageAccumulator`**. The class that takes the place of `MessageAccumulator` when the request goes through `client.beta().messages()`.

**`Message`** (package `com.anthropic.models.messages`). The return type of `accumulator.message()`. That call throws if the stream was not read to its end. When the request uses structured output, passing a class gives the typed message, as in `accumulator.message(BookList.class)`.

The non-beta types fit together like this, given a `client` and a built `MessageCreateParams` named `params`:

```java
import com.anthropic.core.http.StreamResponse;
import com.anthropic.helpers.MessageAccumulator;
import com.anthropic.models.messages.Message;
import com.anthropic.models.messages.RawMessageStreamEvent;

MessageAccumulator accumulator = MessageAccumulator.create();
try (StreamResponse<RawMessageStreamEvent> streamResponse = client.messages().createStreaming(params)) {
    streamResponse.stream().forEach(accumulator::accumulate);
}
Message message = accumulator.message();
```

Here `forEach` visits every event, which satisfies the condition for `message()` on the last line.